The Binder Gauntlet back-test against PD-L1 used eleven presumed non-binders matched to the formats of the known binders. Seven bind unrelated targets: a single domain of caplacizumab, the single-chain Fv brolucizumab, an anti-EGFR adnectin, the anti-HER2 DARPin H10-2-G, the anti-HER2 affibody ZHER2:342, an anti-CTLA-4 anticalin and the de novo interleukin-2 mimetic Neoleukin-2/15. Four are folded proteins with no binding role: Top7, α3D, protein G B1 domain and ubiquitin. The authors note that, to their knowledge, none has been assayed against PD-L1.